A scheduled task that runs in the cloud gets its Cowork monitoring content setting according to the kind of run. When a run starts its own session, it follows the organization's **Content capture** checkboxes and not the per-device `otlpContentCapture` key; with no saved selection, its OpenTelemetry events carry metadata only. When a run continues an existing session, it carries whatever that session carries. Monitoring is available on Team and Enterprise plans.